**What does the Zoom plugin's WebSockets troubleshooting guide actually cover?**

It is a short set of quick diagnostics for Zoom WebSockets event subscriptions. The guide is part of the partner-built Zoom plugin for Claude, which lives in Anthropic's knowledge-work-plugins GitHub repository and helps with planning, building and debugging Zoom integrations.

Three issues are covered. The first is the question "Where Is the WebSocket URL?", for people hunting for an address to connect to. The second is disconnects and reconnect loops. The third is a connection that receives no events. For the URL question, the guide gives a symptom and an explanation, and for the other two it lists common causes followed by fixes.